**`bucket_name` when the setup file creates the bucket**

`bucket_name` is the Amazon S3 name you supply in `provider_config` when registering External Storage for Enterprise Frontier Safeguards (EFS, in beta). One of its rules depends on how the bucket gets made. The Claude Console provides a setup file filled in from your registered details, and if that file is what creates the bucket, the registered name must not match any bucket you already own. This condition comes on top of the format rules and the need for global uniqueness.